A research-assistant product runs agent jobs that last several hours, each in a sandbox for one customer. The customer's credential lasts an hour at most, so the developer wrote a script that kills and relaunches the agent whenever a new one arrives.

A file-based credential removes the need for that script in SDK code. With Linked billing, under the beta Claude Platform OAuth, the credential is the customer's OAuth access token, which bills only that customer. The Anthropic SDK, Claude Code, and the Claude Agent SDK can all read it from a credentials file in a configuration profile.

The developer adds a profile with authentication type `user_oauth`, writes the token to `credentials/customer.json` in the configuration directory, and sets `ANTHROPIC_CONFIG_DIR` and `ANTHROPIC_PROFILE`. After each refresh, the back end supplies the new token and the file is rewritten. The SDK picks up each new token with no restart.